For a copy of a PDF with Claude's cited passages shown in yellow, you need your own annotation step, since Claude API PDF citations supply page numbers and quoted text but no location on the page. With citations from `claude-sonnet-5-5` through the Python SDK, take the quote from `cited_text`, find its matches on the page at 0-based index `page_num`, color each one, and write the result to a new path. The third-party library PyMuPDF does this through `search_for`, `add_highlight_annot`, `set_colors` and `update`.

```python
import fitz  # PyMuPDF

doc = fitz.open(pdf_path)
page = doc[page_num]
text_to_find = citation.cited_text.replace("\u0002", "")
for inst in page.search_for(text_to_find.strip()):
    highlight = page.add_highlight_annot(inst)
    highlight.set_colors({"stroke": (1, 1, 0)})  # yellow
    highlight.update()
doc.save(output_pdf_path)
doc.close()
```